**Timing decides where a link conflict shows up**

Three moments matter when an app links a customer through Claude Platform OAuth linked billing, a beta feature. At the pushed authorization request, nothing goes wrong even if the organization or user profile is already connected. On the person's return to the app, the redirect URI can carry the conflict as an error next to the `state` value. Finally, if the competing connection came into being after the approval, the token endpoint refuses the code exchange. At both later moments the code is `user_profile_already_linked`.